# Questions About the Narrative Parts of a Data Pack

These answers describe the datapack-builder skill, which Claude uses to build investment committee Excel workbooks. It is part of the Investment Banking plugin in Anthropic's financial-services GitHub repository.

**What context does Claude record besides numbers?**
During Phase 1 of the workflow, Document Processing and Data Extraction, the skill calls for notes on the transaction's structure and rationale, the management team's background, investment highlights stated in the input materials, risk factors and considerations, and any data gaps or inconsistencies.

**How long is the Executive Summary?**
Tab 1 is one page, written for busy executives. The business model gets 2-3 sentences and the key investment highlights get 3-5 bullet points. A snapshot table reports Revenue, EBITDA (earnings before interest, taxes, depreciation and amortization) and Growth for the last 3 years plus projections. Key metrics are shown prominently, and a transaction overview is added if applicable.

**Where does the longer investment argument go?**
Tab 8, Investment Highlights, holds it. That tab gives a detailed writeup of competitive strengths, then growth opportunities and strategic initiatives, risk factors and how they are mitigated, an assessment of management and its track record, and a summary of the investment thesis. Clear headers, bullet points and concise paragraphs are the prescribed format.

**How is the industry covered?**
Tab 7, Market Analysis, uses both prose and tables to present market size and growth trends, an overview of the competitive landscape, market share analysis, industry benchmarks and peer comparisons. The regulatory environment appears only if relevant. Market data on this tab needs citations.